Claude Haiku 5.5 suits high-volume and latency-sensitive work whose outputs can be checked. On the GPQA Diamond benchmark, at its default `medium` effort, it scored 85% accuracy, while Claude Opus 5.5 and Claude Sonnet 5.5 each scored 91%. Its cost per correct answer was about a twentieth of Opus 5.5's and about a tenth of Sonnet 5.5's, in Anthropic's measurements.